Zod and Pydantic are the two schema libraries used for full type safety with structured outputs in the Claude Agent SDK. Zod is for TypeScript and Pydantic is for Python. Structured outputs make an agent return validated JSON that matches a schema, and defining that schema with one of these libraries gives the developer strongly typed objects back. The libraries generate the JSON Schema, so it doesn't have to be written by hand. With Zod, pass `target: "draft-7"` when converting, because the SDK validates schemas with JSON Schema draft-07 and rejects schemas that declare a newer version.